**Q: Does `kind: "peer"` on a message origin always mean a different Claude Code session on my computer? I'm working with the TypeScript Agent SDK.**

Not always. A `peer` origin identifies which agent sent the message, and that agent can be an in-process teammate, an in-process subagent, or a cross-session peer, meaning another of your Claude Code sessions.

A cross-session peer doesn't have to be local either. It can run on the same machine, or on another of your machines when its message arrives through Remote Control. Cross-session peers require Claude Code v2.1.224 or later on macOS and Linux, and native Windows has its own requirement for cross-session messaging.